The egress gateway of self-hosted Claude Managed Agents has its own container image, which adds a step to upgrades on Kubernetes. A deployment that uses the gateway must build that image and push it at every upgrade. The tag isn't a free choice: it has to be the same tag that the new release's other images carry.